One trial underlies the token counts in Anthropic's cost estimate for legal summarization: the example prompt run on the sample sublease agreement. Input came to about 105,000 tokens, or about 1 token for every 2.8 characters, on Claude Haiku 5.5 and on Claude Opus 5.5 alike. Output per summary is put at 3,100 tokens for Claude Haiku 5.5 and 6,200 for Claude Opus 5.5. Those output numbers cover more than the summary text, because they include thinking.